**Briefing: the Sequenzy plugin for Claude**

Sequenzy is a plugin in the Claude marketplace, listed at claude.com/marketplace/plugins/sequenzy. Its purpose is to let a person run Sequenzy email marketing from Claude. The listing credits Sequenzy as the maker, and it carries the label "Anthropic verified." Two names therefore appear on the entry in different roles: Sequenzy made the plugin, and Anthropic is named in the verification label.

The listing describes the plugin in one line: "Run Sequenzy email marketing from Claude: subscribers, segments, campaigns, sequences, templates, transactional email and delivery stats." That line names seven areas. In the ordinary vocabulary of email marketing, the terms mean the following:

- **Subscribers** are the people on a mailing list.
- **Segments** are subsets of those subscribers.
- **Campaigns** are marketing emails sent to an audience.
- **Sequences** are series of emails sent in a set order.
- **Templates** are reusable email layouts.
- **Transactional email** is mail prompted by one recipient's action, such as a receipt.
- **Delivery stats** are figures on how sent mail was delivered.

All seven belong to the scope that the Sequenzy plugin's marketplace entry states.